**HTTPS-hosted plugin marketplace (Claude Desktop on 3P)**

An HTTPS-hosted plugin marketplace is a set of static files served from a web server, artifact repository, or object store, which means devices don't need git. Claude Desktop on 3P fetches it through the same proxy and TLS path that the rest of the app uses. The plugin archives and the `marketplace.json` catalog have to share one HTTPS origin, and that origin is the only place the app sends the marketplace credential.